**Citing release checklists one bullet at a time**

*My documents are bulleted checklists, mostly fragments with no periods. I'd like a bullet to be the unit Claude cites. Which format should I send?*

Send custom content documents. With citations on the Claude API, plain text and PDF documents are automatically chunked into sentences by default, and chunks set the smallest citable unit. A custom content document skips that step: the API uses your content blocks as they are. Give each bullet its own block, and citations come back as a 0-indexed content block range into your list.

Custom content is the choice whenever you need more control over citation granularity than sentence chunking offers. Transcripts are another typical case.